**I want an environment variable that gives new Claude Code sessions a starting model but yields to anything more specific. Does one exist?**

Use `ANTHROPIC_DEFAULT_MODEL`, which requires Claude Code v2.1.236 or later. Set it in the form `ANTHROPIC_DEFAULT_MODEL=<alias|name>`, with either a model alias such as `sonnet` or a model name.

A new session starts on that variable's model only when none of the following selects a model:

- the `--model` flag
- the `ANTHROPIC_MODEL` environment variable
- a `model` value in any settings file, including a choice saved with `/model`
- an organization default model

Claude Code also ignores the variable for some values (`default`, `inherit`, `opusplan`, `haiku`), when `enforceAvailableModels` is on, and when the model is excluded by organization restrictions or unavailable to your account.